Get Activity Summaries is an endpoint in the organization analytics part of the Claude API. It is called with the HTTP GET method on the following path:

```
GET /v1/organizations/analytics/summaries
```

The endpoint returns activity summaries for a date range, and those summaries are organization-wide, meaning that they describe activity across the organization as a whole. In Anthropic's API reference it appears on the Summaries page.